The O'Reilly listing in the Claude marketplace describes a plugin that connects Claude to O'Reilly's catalog of technical and professional skills development resources. Its tagline is "Discover O'Reilly's expert learning content," and the listing characterizes the catalog as extensive and high-quality. The page sits among the marketplace plugins on claude.com and carries an "Add to Claude" link.